**Checking where a secret gets sent**

Gareth looks after integrations for a chain of veterinary clinics. After a teammate edits a stored login, he wants to confirm which servers and URL paths it goes to. So far he has tracked this in a spreadsheet.

The login is a Claude Tag Bundle credential, a secret that Claude Tag adds to a session's requests to an outside service. The example response of the Claude API's beta Update Bundle Credential endpoint shows its scope as two arrays:

```json
{
  "allowed_hosts": ["api.example.com"],
  "path_prefixes": ["/api/v1/"]
}
```

`allowed_hosts` lists the hosts to send the credential to, and `path_prefixes` lists the starts of the paths. In a request, each is sent as the whole list: 1 to 100 hosts, and up to 8 prefixes that each start with `/`. Null or an empty `path_prefixes` allows every path. Letting the credential match new requests requires the secret.